**A made-up starting marker on a fresh install**

The installer for a coworking chain's lobby dashboard seeds its "last seen" setting with a dummy string, so the field is never blank. On first launch the event list fails, and the error quotes the dummy string back.

The dashboard reads the Claude Compliance API's Activity Feed. There, an `after_id` or `before_id` value that is neither a cursor the API issued nor a well-formed activity ID returns a 400 `invalid_request_error` echoing what was sent, for example:

```text
Invalid activity_id format: 'activity_invalid123'
```

The echoed text shows which bad value reached the server. Remove the seed, and fill the setting only with a `first_id` or `last_id` copied from the previous page. Treat those values as opaque strings, never build a cursor from an object ID, and stop requesting pages once `has_more` is `false`.